The flexible `to_json` schema approach, in which Claude on Amazon Bedrock passes extracted data to a generic tool that accepts any object while the prompt defines the fields, fits three situations well. It suits rapid prototyping and experimentation, simple data extraction tasks, and work where the data requirements change frequently. Critical production extraction, complex nested structures and cases needing the highest possible accuracy call for a dedicated schema instead.